# A pairing session on catch clauses

Two developers are looking at a Swift meeting-notes app that calls Claude Sonnet 5 through Claude for Foundation Models, the beta package for Apple's Foundation Models framework on the OS 27 betas.

**Mina:** I pasted in a huge transcript, and my "text too long" alert never appeared. It's tied to `LanguageModelError.contextSizeExceeded`.

**Theo:** That case has two triggers. One is HTTP 413, a request over the API's size limit. The other is an invalid request whose message contains the word `context`. The usual prompt-too-long error is neither.

**Mina:** Where does it go?

**Theo:** It joins the other unmapped API errors, such as invalid requests and permission errors. Their type isn't public, so you have nothing to match on. A plain `catch` receives them, and `localizedDescription` gives you the API's message. Structure it like this:

```swift
do {
  let response = try await session.respond(to: prompt)
  print(response.content)
} catch ClaudeError.missingCredential {
  // For example, prompt for a Developer API key.
} catch let error as LanguageModelError {
  // Framework-shaped errors.
} catch {
  print(error.localizedDescription)
}
```

**Mina:** What counts as framework-shaped?

**Theo:** Rate limits, timeouts, guardrails, `.contextSizeExceeded` and decoding. A request that outlasts the configured timeout is `LanguageModelError.timeout`, for instance.

**Mina:** And the first clause takes every authentication failure?

**Theo:** Not under App Attest, the mode where Apple's service proves that the build is genuine. There the failure is `ClaudeError.attestationFailed`. In this layout it drops to the last clause along with the other `ClaudeError` cases, other API errors and transport errors.

**Mina:** So the too-long alert has to be driven from the final `catch` as well as from the middle one.